`page` is an optional string query parameter of the Claude Compliance API's List organization users endpoint, `GET /v1/compliance/organizations/{org_uuid}/users`. It accepts the pagination token found in the `next_page` field of a previous response and retrieves the following page of results. The token is opaque: clients should not parse or interpret its contents, since the format may change without notice.